Wiley Scholar Gateway is a plugin that appears in the Claude marketplace on claude.com. Its listing describes it as the "Scholar Gateway MCP server by Wiley for accessing academic research and publications." Wiley is named there as the maker of the server, and the stated purpose is access to scholarly material, meaning academic research and publications. The marketplace page carries an "Add to Claude" link for the plugin.